For workflows, Claude has `workflow_pause` and `workflow_delete`. For the blocklist, it has `blocklist_add`, `blocklist_remove` and `blocklist_list`. For leads, it has `leads_list`, `lead_get`, `lead_update` and `lead_note_add`; the list tool uses the plural `leads_`, while the other three use the singular `lead_`. These nine tools come with the Revnu connector, the Claude marketplace connector for the AI growth agent Revnu.